# Troubleshooting: Claude computer use clicks miss their targets

With the computer use tool on the Claude API, Claude looks at screenshots that your application returns and asks your application to click at pixel coordinates. The pattern of the misses usually points to the cause.

**Every click is shifted the same way.** Claude's coordinates are in the pixel space of the screenshot it received. Your code is probably applying them, unscaled, to a display of another size. Multiply each coordinate by the ratio of screen size to screenshot size before you click. On a macOS Retina display, also account for the 2x device pixel ratio.

**Clicks land close but not on the control.** Three causes are likely: the target is very small, downscaling a 4K or larger source removed detail, or resizing distorted the aspect ratio. Keep the `zoom` member of the toolset enabled and implement it, so that Claude can inspect the region at full resolution. Capture at a lower DPI or crop to the relevant region, and preserve the aspect ratio when you resize.

**A different element gets clicked.** The instruction is likely ambiguous, or similar-looking elements sit nearby. Describe the position, as in "the blue Submit button in the bottom-right", and split the interaction into smaller steps.

**Accuracy is poor everywhere.** The resolution is probably too low. Try 1280x720 as a baseline.

**The model can also matter.** Among models that use the beta `computer_20251124` tool version, Claude Sonnet 4.6 clicks with more mechanical precision than Claude Opus 4.6 and holds up better when screenshots need heavy downscaling. Claude Opus 4.7 is roughly comparable to Claude Sonnet 4.6 in click precision, and its higher resolution limit means that screenshots need less downscaling.